**Three strategies for prefix check failures**

Prefix check failures, where a thinking block is resent to a model with preserved thinking (such as Claude Opus 5.5) after content before it changed, can be handled three ways:

1. **Append-only integration:** return assistant turns unchanged, keep `system` and `tools` fixed, and add updates at the end. Your code then causes no failures.
2. **`"error"` on every request:** each failure is a 400 error to catch.
3. **Setting unset:** catch the 400 error and also watch for failing thinking that reached Claude.

Option 2 needs the beta header `thinking-binding-controls-2026-08-01`:

```python
thinking={
    "type": "adaptive",
    "block_binding": {"prefix_mismatch_behavior": "error"},
}
```